Guests of a boutique hotel chain keep getting last month's concierge behavior, even though the team improved the prompt twice since then. The cause is a revision number stored in a config file that nobody remembered to bump.

The concierge is a Managed Agents agent on Claude Platform, where each update that changes an agent creates a new numbered version. When conversations should simply pick up the newest one, the app has no need to track numbers. Passing the agent's ID as a plain string in the `agent` parameter selects the latest version. In the Python SDK:

```python
session = client.beta.sessions.create(
    agent=agent.id,
    environment_id=environment_id,
)
```

The `environment_id` names the template used to provision the container where tools execute. "Latest" is determined at session-creation time, so a prompt update reaches the sessions created after it.